**Most of our traffic is easy, but maybe one request in a while is really tricky. To cut cost, should I drop thinking altogether or is there something gentler?**

Lower the effort setting and leave thinking on. Effort is the control to reach for when you want faster or cheaper Claude responses, because at lower effort Claude can still think about the rare hard request. With thinking off on a model that allows it, such as Claude Haiku 5.5 with `"disabled"`, Claude answers your tricky request with no reasoning at all, and quality falls on tasks with several steps.

Low effort is also more portable: it works on models that always think, such as Claude Sonnet 5.6. Consider turning off thinking on the Messages API only after you've measured that a short task is still too slow at `low` effort.